**If I ask Claude to write up an invoice in SuperBooks, it stays a draft until I approve it, right? I don't want a client getting something half-finished.**

That's right. Through the SuperBooks connector, Claude can draft a new invoice in your account, and the SuperBooks listing in the Claude marketplace says the draft is "never sent until you say so". Drafting and sending are separate steps, which matters because sending an invoice emails it to your customer. You can have Claude prepare the invoice first and tell it to send only when you are ready for the customer to receive it.